**Connectors and skills in the Tines 3B connector**

The Tines 3B connector lets Claude manage connectors and skills inside a Tines 3B tenant. According to the Claude marketplace listing, Claude can connect workflow steps to third-party apps, test connections, and create or publish reusable Agent Skills. These names appear among its tools:

```
connect_step_to_app
disconnect_step_from_app
get_connector_docs
create_skill
```